**The roadmap-update summary**

The roadmap-update skill in Anthropic's Product Management plugin has Claude produce a summary in up to four parts. A status overview counts items in progress, completed this period and at risk. Roadmap items each show a name and one-line description, status indicator, target timeframe or date, owner and key dependencies, grouped by timeframe or quarter, or by theme/goal if the user prefers. Risks and dependencies cover blocked or at-risk items, cross-team dependencies and approaching hard deadlines. For an update to an existing roadmap, a last part summarizes what changed.